An admin at a crossword-puzzle publisher removed the wrong "Sam" from the company's Claude Platform organization, noticed within the hour and sent a fresh invitation. Sam accepted, but the clue-drafting script on Sam's laptop still can't call the Claude API with the credential saved in its settings.

That credential is a personal API key, one that belongs to an individual user. Claude Platform archives personal keys when their user is removed from the organization, and archived keys are not restored when the user is re-invited. Sam has to create a new key and put it wherever the old one was stored, such as the `ANTHROPIC_API_KEY` environment variable. Any other personal keys that Sam held were archived as well and need replacing in the same way.